An open-source contributor in a distant time zone wants a meeting moved, and he also wonders who picks which proposal about file-like content gets discussed first. He assumes every such question needs a full vote.

In the Model Context Protocol (MCP) Filesystems Working Group, which brings filesystem semantics to MCP Resources, these matters belong to the WG Leads. The Leads settle meeting logistics and scheduling on their own authority, and they likewise set the priority of proposals inside the group. Triaging and closing SEPs (MCP's numbered proposals) that fall within the group's scope is also an autonomous call for the Leads, with one condition attached: they must document their rationale. He should therefore take his scheduling request to a Lead, and he can expect written reasons whenever an in-scope SEP is closed.